A developer's bot posts Claude's nightly project summary to a team channel. One morning it posted an error in place of a summary, even though her script had confirmed that the `subtype` field said `"success"`.

She checked the wrong field. In the output of Claude Code's `claude -p --output-format json`, an API error that ends the run, such as a failed sign-in or a rate limit, sets `is_error` to `true` while `subtype` is still `"success"`. To avoid treating an error as Claude's answer, a script should check `is_error` before it uses `result`:

```bash
out=$(claude -p "Summarize this project" --output-format json)
if [ "$(printf '%s' "$out" | jq -r '.is_error')" = "true" ]; then
  echo "run failed" >&2
else
  printf '%s' "$out" | jq -r '.result'
fi
```

The jq tool in this script extracts fields from the JSON.